**Repeating a `tool_definition`**

A `tool_definition` is the object that carries a full tool definition inside a `tool_addition` block of a mid-conversation system message. On the Claude Messages API, with the `inline-tools-2026-09-15` beta header and a model that supports mid-conversation system messages, sending an identical definition again changes nothing. Resending is safe, for example on a retry. The behavior depends on the definition being identical: a different definition under the same name replaces the earlier one from that position onward.